**Rules for `initial_events` when creating a session**

`initial_events` lets a Claude Managed Agents CreateSession call (beta header `managed-agents-2026-04-01`) deliver events and start the agent loop at once. The field is optional and holds at most 50 events. Two types are accepted, `user.message` and `user.define_outcome`; `system.message` and all tool-result kinds are excluded. Validation is all-or-nothing, so the list passes or fails as a whole.

```json
{
  "agent": "agent_abc123",
  "environment_id": "env_abc123",
  "initial_events": [
    { "type": "user.message", "content": [{ "type": "text", "text": "Review the auth module." }] }
  ]
}
```